**Q: Zoom Meeting SDK events on macOS are behaving randomly. Where do I look?**

Look at when your event listeners are attached and detached. The fast decision tree in the Zoom plugin's Meeting SDK macOS 5-Minute Preflight Runbook (anthropics/knowledge-work-plugins repository) maps random event behavior to two causes: listeners attached multiple times, or listeners detached too early. Other steps of the runbook give the intended timing. Event handlers are registered when the SDK is initialized, and listeners and subscriptions are removed during component or app teardown. It also advises keeping handlers idempotent, so that a repeated call does not produce duplicate actions. Trace your code for a second attachment or a removal that happens before teardown.